Permission errors during a sandboxed Jest run can come from Watchman, because it reaches for files that lie beyond the sandbox's boundaries. Turning it off lets Jest use the file watcher built into it instead. The tip that Anthropic Sandbox Runtime (srt) gives for this case is to pass `--no-watchman` inside the wrapped command:

```bash
srt "jest --no-watchman"
```